To find out where a freshly pushed plugin version stands, a developer opens the plugin from **Submissions** in the Claude directory's developer portal and reads the status next to its name and the card beneath it. Tracking isn't limited to the first release: every new plugin version can be followed as it moves through the security scan, review, and publishing. The guide that covers this is "Submit your plugin".